**Too much on screen for a small change**

A technical writer asks Claude Code to fix wording across a docs repository. She cares about what she asked, roughly what was edited, and Claude's answer, and she keeps scrolling past tool output to find them. She runs the CLI in fullscreen rendering, a research preview, and the `/focus` command gives her a quieter view.

After she runs `/focus`, the screen shows three things only: her last prompt, a one-line summary of the tool calls with edit diffstats (short counts of what changed), and the final response. The choice persists across sessions, so tomorrow's session opens the same way. On a day when she wants the normal view back, she runs `/focus` a second time to turn it off.